**My group leader wants to know whether we'd come out of the Claude Academy course for scientists with anything usable, or only notes. Do you make something in it?**

You build three things in AI Fluency for Scientists (beta). One is a workspace where Claude already knows your research, so you can stop explaining it. Another is an agent, meaning an AI to which you hand a whole workflow, that finds the new papers in your field and reports to you every week. The third is a five-task benchmark, a repeatable test that shows whether a new model is better at your own work. All three are built around your research, so each member of your group would end up with versions tied to their own field and tasks.